`name_hash` and `email_hash` are fields in `external_user_details` on a Claude Platform user profile, the record for one end customer. They let Anthropic see which of your user profiles share a name or an email address. You compute the values yourself, and the function is your choice. Only values computed the same way match, so apply one function to every user profile and treat case and whitespace identically each time.